**Ingestion gate: count tokens before calling Claude**

An ingestion gate is a check placed in front of a Claude API call when user-supplied input has no size bound. It is built on the token-counting endpoint, and the order matters: count first, then decide. An oversize payload has three possible treatments. It can be truncated, it can be summarized, or it can be routed to the Files API. One limit applies to the endpoint itself: it rejects server tools.